A library-catalog vendor wants its overnight record-enrichment worker to have a non-human identity in its Anthropic organization. The developer's provisioning script authenticates with an `sk-ant-admin...` key, and the request to create that identity is rejected.

Such identities are service accounts, managed by Claude Platform's Admin API at `/v1/organizations/service_accounts`. These endpoints are OAuth-only: they need an `org:admin` bearer token and refuse API keys. The token goes in `ANTHROPIC_AUTH_TOKEN`, and `ANTHROPIC_API_KEY` has to be unset, because the SDK and CLI use the API key when both are present.

With that token, the Python SDK (releases from August 26, 2026 on) offers `create`, `list` and `archive` on `client.beta.organization.service_accounts`. The CLI equivalent is `ant beta:organization:service-accounts create|list|archive`.

```bash
ant beta:organization:service-accounts list
```

Tokens from an interactive `ant auth login` are short-lived; a 401 means exporting a fresh one.